Before each desktop rollout, a systems administrator read the release notes by eye and typed the matching Claude Code version into the script that prepares his remote servers. He wanted the script to look the number up itself.

A published version file does that. Claude Desktop v7.37095.0 (2026-11-24) added a one-line file with each release's bundled Claude Code version, so that administrators of SSH hosts can read it from a script. It exists for releases from 6.28899.2 on:

```bash
curl https://downloads.claude.ai/releases/win32/x64/<desktop-version>/claude_code_version
```

He replaces `<desktop-version>` with the Claude Desktop release that he's about to roll out. Although this path contains `win32/x64`, every platform's file says the same, so the address also serves a fleet of Macs. Releases older than 6.28899.2 aren't covered.